**What does a sandbox see if the agent tries to reach a site I never allowed? I'm about to enable the egress gateway on self-hosted Claude Managed Agents and want to recognize the failure.**

It sees a `403` error. The gateway, `cma-egress`, refuses any request to a host that is missing from the server's `egress.allowed_hostnames` list.

Once the gateway is on, sandboxes reach the internet only through it, so this refusal applies to every outbound request, including downloads that have nothing to do with a credential. If your list holds only `api.github.com`, a command that fetches from any other host gets the `403`. Entries must be exact public hostnames with no wildcards, so include each host that your agents' commands download from.